Upcoming reviews on the launch tracker are monitored in Claude for Legal by a scheduled agent called launch-watcher. When launch review flags one feature, the closer examination of that feature's risk is done by feature-risk-assessment, a skill listed without any slash command of its own. Anthropic ships both in the product-legal plugin of the anthropics/claude-for-legal repository, and an attorney reviews whatever the plugin produces.